**Q: Beyond the model itself, what help did Anthropic give Graphite?**

Anthropic's case study on Graphite, the developer platform with a Claude-powered code reviewer, describes two kinds of help. First, Anthropic's team gave guidance on evaluation frameworks and implementation strategies through a dedicated Slack channel. Co-founder Tomas Reimers said: "We found it to be incredibly helpful just for getting advice on how we should structure our evals and our code in general." Second, when Graphite's October 2024 launch faced unexpected demand, Anthropic quickly helped scale Graphite's rate limits so that it could meet customer needs.